On her own machine, a genealogy site's developer has every Python library she could want. Her instructions for Claude on reading parish-record PDFs say only this:

```markdown
Use the pdf library to process the file.
```

In an Agent Skill, the `SKILL.md` instructions that run in a code execution environment, that line is a bad example because it assumes installation. Skill authors should not take a package's availability for granted. Required packages belong in the instructions by name, and each should be verified as available, using the code execution tool documentation.

Verification matters because the limits differ by platform. On claude.ai, Skills can install packages from npm and PyPI and pull from GitHub repositories. The Claude API has no network access and no runtime package installation. The developer should name the package she needs, such as `pypdf`, list it in `SKILL.md`, and confirm it is available where the Skill will run.